**My company already calls Claude Fable 5. Does that access automatically include Claude Mythos 5?**

No. Claude Mythos 5 is offered separately from Claude Fable 5, so being able to call `claude-fable-5` doesn't settle it. Mythos 5 exists for defensive cybersecurity workflows, and Anthropic makes it available only to organizations verified through one of its verification programs. The Cyber Verification Program is one example.

If your organization does get verified, budgeting is simple, because Claude Mythos 5 shares Claude Fable 5's specifications and pricing. That means a 1M-token context window, 128K max output tokens, $10 per million input tokens and $50 per million output tokens.